**Q: I remember Cowork not letting me attach my whole home folder. I'd like Claude to work across everything on my machine, maybe an entire drive. Is that still out of reach?**

No. Claude Desktop v1.46388.3 (2026-09-04) added support in Cowork for attaching your home folder, Windows Documents, AppData, the macOS Library folder, and whole drives.

Attaching one of these locations doesn't open everything inside it. Claude's own configuration and session data stay off-limits. Certain credential and shell-startup locations also stay off-limits, for example SSH keys, AWS and Google Cloud credentials, and bash, zsh and PowerShell profile files. If you attach your home folder and Claude can't reach your zsh profile or SSH keys, that is the intended behavior.